`ip_ranges_version` gets a new value in the response to a `POST /v1/organizations/ip_allowlist` request that changes the list through the Claude Admin API (beta). The same response holds the new list, sorted as text:

```json
"ip_ranges": ["198.51.100.0/24", "2001:db8::/48", "203.0.113.0/24"]
```

Text ordering is why the IPv6 range sits between two IPv4 ranges. The request itself saves every one of its changes or saves none.